**Copying a live agent request into a batch**

Suppose a developer takes a request body from an interactive agent on the Claude Messages API and reuses it as a batch item with this field intact:

```json
"thread": {"type": "create"}
```

The batch results will show that item ending in an `invalid_request_error`. The field belongs to message threads, a beta feature that can't be combined with Message Batches.